Sign-in for Claude for Microsoft 365 from the Enterprise Admin Console has several prerequisites inside the organization. The admin who turns it on must be an Owner or Primary Owner. The users must be members of the organization. The Connection page under Desktop 3P must be saved, and the provider must meet the add-in's requirements. Bedrock Mantle isn't supported, and neither are custom Bedrock base URLs.